**Q: I saw that self-hosted Managed Agents gets special treatment for zero data retention. Does some part of Managed Agents get a similar carve-out for HIPAA?**

No part does. Claude Managed Agents, currently in beta, is not eligible for HIPAA, and that status applies to all Managed Agents sub-features. Cloud environments, the `type: cloud` configurations that run each session in its own isolated sandbox, are among them.

The carve-out you saw belongs to a different item. For zero data retention (ZDR), Managed Agents is not eligible except for self-hosted Managed Agents under Legacy ZDR. That exception is about ZDR only and doesn't carry over to HIPAA, where ineligibility covers every sub-feature of Managed Agents.